**`zoomSdk.removeEventListener` (Zoom Apps SDK)**

`zoomSdk.removeEventListener` removes an event listener in the Zoom Apps SDK. It takes the event name and a handler function. In the events reference of the partner-built Zoom plugin for Claude, the handler is stored in a variable, passed to `zoomSdk.addEventListener('onMeeting', handler)`, and later passed unchanged to the removal call.

```javascript
const handler = (event) => { ... };
zoomSdk.addEventListener('onMeeting', handler);

// Later, remove it
zoomSdk.removeEventListener('onMeeting', handler);
```